An analyst building a prospect's proposal can check how every account, holding or value was obtained, because each is assigned one of three origins. A figure read off a file cites that file. One taken from a tool's record of a conversation names the tool and the conversation date. An inferred figure comes with an explanation of the inference. Claude for Financial Advisors, an Anthropic plugin, collects these in the Inferred vs. Read table of its prospect-intake analyst handoff template.